**Decision Guide: Does viaNexus vAST Fit Your AI Workflow?**

viaNexus vAST appears in the Claude marketplace as a way to power AI workflows with financial data. Behind it is viaNexus, a marketplace that delivers prices, news, fundamentals and global macroeconomic data directly from provider partners. Three questions help to judge the fit.

**1. Does your work fall in one of its target areas?**
viaNexus offers a unified integration for agentic finance, global macro, corporate actions and equity research. It calls itself the leading financial data marketplace and fintech infrastructure for AI workflows, which is the company's own description.

**2. Is the data you need on its list?**
Compare your requirements with the kinds of data that viaNexus gives access to:

- For market levels, it has real-time and historical stock prices and index data.
- For company events, it has dividends, stock splits, IPOs (initial public offerings) and corporate actions.
- For company research, it has fundamentals, estimates, news and earnings transcripts.
- For the wider economy, it has global macro data.

**3. How do you want your agents to authenticate?**
vAST does not rely on static API keys. Its machine authentication uses OAuth 2.0 (PKCE) together with signed software statements, and it replaces those keys with short-lived, scoped tokens. A scoped token is limited in what it permits, and a short-lived one expires soon. viaNexus claims that this approach eliminates credential leaks in production AI workflows. A team that prefers expiring, limited tokens to fixed keys will find that vAST follows that model.